Field surveyors at an engineering company tether their laptops to phones, and their copies of the Claude app lag behind the office machines. Nadia, their administrator, wants them current sooner and needs to know what the surveyors will feel.

Setting `autoUpdaterEnforcementHours` in Claude Desktop shortens the 72-hour enforcement window, the period after a download at whose end the app forces a restart. It takes 1 to 72 hours and brings two further effects.

First, an automatic update skips the wait of up to 12 hours that it otherwise makes on a Low Data or metered network. Second, the enforced restart happens as soon as the window ends, without waiting for a pause in user activity, so a surveyor may be interrupted while typing. The restart still waits while Claude is working on a task or the update server gives no answer.